A Claude workspace administrator at a legal aid office was asked to enable a new connector and wanted a list of what it exposed before agreeing. The Paxton Legal Research listing in the Claude marketplace names five tools:

- `get_citator_info`
- `get_source_text`
- `search_administrative_decisions`
- `search_case_law`
- `search_legal_research`

Three of the names begin with `search_` and two with `get_`. Paxton describes the connector as read-only, able to search legal sources but not to edit or upload documents. The listing says the connector searches U.S. statutes, regulations, rules, case law and indexed EEOC and NLRB decisions, retrieves full source text, and lets users inspect case citation relationships and available status information. She recorded the five tool names in her notes and enabled Paxton Legal Research for the office's attorneys.